An IT administrator manages laptops through device-management profiles, and developers keep asking which agent settings actually apply on their machines. She wants a small diagnostic script that prints the final result without launching the whole command-line tool.

`resolveSettings()` in the Claude Agent SDK for TypeScript suits that script. Version 0.2.136 added it as an alpha feature. It inspects the effective merged settings, meaning the result after the settings are combined, without spawning the Claude CLI.

It matters for her fleet that the function also reads MDM (mobile device management) settings from plist, HKLM and HKCU, for parity with CLI startup. Her script needs version 0.2.136 or later, calls `resolveSettings()` and prints what comes back. She notes in the script's help text that the function was released as alpha.